**`prefix_mismatch_behavior` at `"error"`: tool and system prompt edits**

`prefix_mismatch_behavior`, the setting tied to prefix checks on thinking blocks, was set to `"error"` in Anthropic's November 9, 2026 Messages API test on Claude Opus 5.5 and Claude Fable 5.2, with adaptive thinking. Adding one tool to `tools` returned a 400 error, and so did rewording the system prompt. Both edits failed in a conversation that was never compacted, and again right after a compaction whose reply held a thinking block. The test counted one conversation of each kind per model.